**Where do the model and system prompt go in Claude Managed Agents? I assumed I'd pass them every time I start a session.**

Put them on the agent, and create the agent first. In Claude Managed Agents (beta, header `anthropic-beta: managed-agents-2026-04-01`), CreateAgent is the starting point. Five settings are top-level fields of the agent object: `model`, `system`, `tools`, `mcp_servers` and `skills`.

```json
{
  "name": "code-reviewer",
  "model": "claude-opus-5-6",
  "system": "Review code for bugs.",
  "tools": [{ "type": "agent_toolset_20260401" }]
}
```

A session then points at that agent through its `agent` field. The one way to change those five settings for a single session is the `agent_with_overrides` form of the `agent` field. In every other case they stay on the agent.